**Q: Four people left the company, so I removed them from our Claude Enterprise organization. Why didn't our bill go down?**

Removing a member and reducing your seat count are two different actions. When you remove someone from a Claude Enterprise organization, their seat opens up so it can be assigned to another person. Your total seat allocation stays the same, and so does the bill. You now have four available seats.

To pay less, the total seat allocation has to be reduced. On a self-serve Enterprise plan, reductions take effect only at renewal, because seats can't be removed during the annual term. On a sales-assisted plan, raise the change with your account manager.